**How do I get Playwright or the iOS Simulator working from sandboxed commands in Claude Code on macOS? I've heard they need some system services allowed.**

Tools like these communicate over XPC, so their services must be listed in `sandbox.network.allowMachLookup`. That array names additional XPC and Mach services that the macOS sandbox may look up, and it is unset by default. An entry covering the simulator's service prefix looks like `"allowMachLookup": ["com.apple.CoreSimulator.*"]`.

Every entry opens a path out of the sandbox. Sandboxed commands can reach each service you list, and the sandbox doesn't confine what those services do on the commands' behalf. The key can go in any settings file, with limits on project and local settings.